# Federation Rules in the Claude API: Match and Target Objects

The Claude API's organization endpoints include a resource called the federation rule, which is part of workload identity federation (WIF). Rules live under `/v1/organizations/federation_rules`. A **POST** to that path creates a rule, and a **GET** on it lists the organization's rules. Either call needs an OAuth access token carrying the `org:admin` scope, and an Admin API key will not be accepted in its place.

Two object types are defined for federation rules.

**`FederationRuleMatch`** answers the question "Does the incoming JWT qualify?", where a JWT is a JSON Web Token. Evaluation covers only the fields that have values. Every populated field has to pass, and any field that is omitted is skipped.

A minimum applies to what the match object contains. It needs one or more of these three fields:

- `subject_prefix`, provided that it is not a wildcard-only value like `*`
- `claims`
- `condition`

Setting `audience` and nothing else falls short of this minimum. So does an `iss` entry in `claims` whose value is the same as the issuer's own `issuer_url`, because such an entry narrows nothing.

**`ServiceAccountTarget`** is the second object. Its purpose is to bind to one fixed service account, which it identifies by ID.

The two objects therefore have separate jobs. `FederationRuleMatch` decides whether a token qualifies, while `ServiceAccountTarget` names a service account to bind to.